A graduate student named Wen keeps her thesis chapter in one browser tab and Claude in another, and she is tired of copying paragraphs back and forth between them.

The Claude for Google Workspace add-on, announced by Anthropic in public beta on October 6, 2026, removes that shuttling. Claude opens in a sidebar next to the file, so there is no need to switch between apps or browser tabs. It can read the doc, sheet, or deck that is open, see which text, cells, or slides are selected, and make changes directly in the file. Wen can highlight one awkward paragraph in Google Docs and ask about it in the sidebar. Claude sees the selection and can edit the chapter itself, so nothing has to be pasted back.